**The `%LOCALAPPDATA%\Claude-3p` folder**

`%LOCALAPPDATA%\Claude-3p` is an application data location for Claude Desktop for Claude for Government on Windows. Leave it out of NTFS compression policies and Encrypting File System (EFS) policies. Either kind of policy can keep the app's virtual machine from starting. That virtual machine is where Cowork, the agentic workspace in Claude Desktop, runs the shell commands Claude issues, and Advanced file analysis in Chat uses it as well.